Minimizing hallucinations is the reason Anthropic gives for having cited text point back to the source documents. After analyzing a query, Claude writes a response in which any claim derived from the supplied material carries a precise citation, based on the document chunks (pieces such as sentences) and context it was given. Anthropic described this behavior for Citations, the API feature it announced on June 23, 2025 for Claude 3.5 Haiku and the new Claude 3.5 Sonnet.